**Q: There are a couple of sites I never want my Claude Managed Agents agent to read. Everything else is fine. Is a blocklist possible, or only an allowlist?**

Both became available on August 19, 2026. An agent's `web_search` and `web_fetch` tools each have an entry in the `configs` array of the `agent_toolset_20260401` toolset, and that release let you set `allowed_domains` or `blocked_domains` on those entries to restrict which sites the tools could reach. For a short list of unwanted sites, `blocked_domains` is the one to use. Since the setting lives on each tool's entry, add it to both if the agent searches and fetches. The release also gave each tool one option of its own: `web_search` accepted `user_location`, and `web_fetch` accepted `max_content_tokens`.